Hana manages a bakery's ordering spreadsheet and wrote a Claude Code skill with instructions for reconciling supplier invoices, but she summed it up in the header as just "invoice help" and worries Claude won't know when it is relevant. The example-skill template in Anthropic's claude-plugins-official repository points to the field she should fix: the `description` in SKILL.md's frontmatter. The template calls this field crucial because "it tells Claude when to invoke the skill."

It advises putting three things in the description: specific trigger phrases users might say, keywords that indicate relevance, and the topic areas the skill covers. For Hana, that means quoting requests she actually makes, such as "reconcile this invoice", adding a keyword like "supplier", and naming the topic, invoice checking.